Rejection of a token before any session logic executes is what happens in Zoom Cobrowse when claim names are wrong. A custom alias substituted for a required claim name is such a mistake. For this reason, the Zoom plugin's Cobrowse 5-Minute Preflight Runbook tells developers to confirm that the JWT (JSON Web Token) spells each required claim exactly, with `user_id` cited as one example.